A park ranger supervisor is getting a new workstation next week and wants his Claude chats and projects packed into one file he can take along.

In Claude Desktop connected to Claude for Government, the export feature creates that file, as long as his organization allows it. On the old computer, he follows these steps:

1. Open the account menu and select Settings.
2. Open the Import and export page.
3. Select Export, then select Export again in the dialog.
4. Choose where to save the zip file.

He should read the last screen before closing it, because it lists anything the export skipped. The zip file is not encrypted, so he keeps it private. Importing it later requires an up-to-date Claude Desktop on both computers and the same operating system on each.